Two workspaces serve a subtitle-translation service on Claude Platform on AWS: an old one from its prototype days and one created in October 2026. An engineer assumes both run the model in the same place and wants a way to choose that place.

The creation date matters. Anthropic uses AWS infrastructure to process API requests, run inference and store workspace content such as prompts, outputs, files, Skills and batches. Workspaces created before September 18, 2026, 00:00 UTC are the exception: for them, Anthropic might handle requests, keep data and run inference outside AWS. If the prototype workspace predates that moment, the exception covers it. For old and new workspaces alike, subservices might change without notice.

To pin inference to a specific geography, the engineer sets the `inference_geo` parameter, and sets it on each request.